`display_name` and `metadata` are optional arguments of the `anthropic_beta_vault_credential` resource in the Anthropic Terraform provider. `display_name` is a human-readable name for the credential and can be up to 255 characters long. `metadata` is a map of strings holding arbitrary key-value data, limited to 16 pairs, with keys up to 64 characters and values up to 512 characters.

```terraform
display_name = "Example credential"
metadata     = { environment = "production" }
```